Claude prompt caching typically fails as a regression, not as a bad first implementation. It works when written, and then a later change to prompt assembly (the code that builds `tools`, `system` and `messages`) makes every request miss. Examples include a new dynamic field in the system prompt, a feature that rewrites conversation history, or a tool list that stopped being deterministic. Such a break can go unnoticed for months.